Aisha maintains a small Go utility that she is turning into a tool provider for Claude for Desktop. She likes the `fmt` package for her status messages and wants the destination of each message to be visible in the code itself.

Because her program is a STDIO-based Model Context Protocol (MCP) server, its stdout must stay free for JSON-RPC messages; writing there corrupts them and breaks the server. She can still use `fmt` by naming stderr explicitly. `fmt.Fprintf(os.Stderr, ...)` handles formatted messages, and `fmt.Fprintln` handles plain lines:

```go
fmt.Fprintln(os.Stderr, "Processing request")
```

What she must avoid are `fmt.Println()` and `fmt.Printf()`, which look similar but write to stdout. If she later prefers not to name the stream each time, `log.Println()` is the other safe option for a STDIO-based Go MCP server, since it defaults to stderr.